**`httpx2` and `httpx` entries: one test for each**

`httpx2` belongs in a project's dependency list once any of its modules imports it directly after the move to the `anthropic` Python SDK 1.x. Installing `anthropic` does bring this fork of `httpx` along transitively, yet a direct import should be backed by its own declaration. `httpx` is judged by a separate test: the entry stays only while something other than the SDK still uses the library. A project can therefore end up declaring either package, both of them, or neither.